**Making one skill usable in every project with Claude Code**

A skill that should follow you from one repository to the next on the same machine belongs under your home directory. Make a folder named for the skill, for example with `mkdir -p ~/.claude/skills/summarize-changes`, and write the skill file to the path below. Claude Code calls this a personal skill, stored in the personal skills folder. Cowork and cloud sessions don't load skills from there.

```text
~/.claude/skills/summarize-changes/SKILL.md
```